Asking Claude in ordinary words which well-matched companies showed interest this week, and what they looked at on the website, is possible with the Leadfeeder connector in place. The same conversation can go on to add the right contacts to those companies, build lists, tag them, and check usage. All of these plain-language requests come from the description of Leadfeeder in its listing on the Claude marketplace.